**Q: I'm new to this. Why would I need Agent Skills when I can just write a good prompt or define a normal tool? What are the downsides of those?**

Anthropic's comparison of ways to extend an agent names a trade-off for each. Prompts are conversation-level instructions for one-off tasks. They load in every conversation they're included in and are always in context, and the drawback is that the same guidance gets repeated across conversations.

Traditional tools are fixed functions. They are always available, their descriptions sit in context, and the model can't always modify or extend them.

Agent Skills, which are folders of instructions and scripts, differ on these points: they load on demand and cost about 100 tokens per skill until triggered, though they depend on a well-written description to trigger.